Worried about losing a long form halfway through, Yuki copies every answer into a notes file while submitting her translation-glossary server to the Claude Connectors Directory. She also wants to know how much is still ahead.

The developer portal at claude.ai/directory/manage, open to anyone on a paid Claude plan, takes an **MCP connector** submission in ten steps:

1. Connection
2. Tools
3. Listing
4. Use cases
5. Company
6. Authentication
7. Data handling
8. Test & launch
9. Compliance
10. Review and submit

Progress saves automatically in the browser as she moves between steps. Within a browser session she can go back from Compliance to Listing, fix a typo, and lose nothing. The saving is tied to her browser, and that assurance covers the current session.